**Adding and removing tools mid-conversation in the TypeScript SDK**

Support for changing the set of tools partway through a conversation reached the Anthropic TypeScript SDK across two releases. The blocks that represent adding or removing a tool, along with the events named `tool_change`, came first, on 2026-07-24 in 0.115.0. The beta for tool changes in the middle of a conversation followed on 2026-08-07 in 0.116.0, and its identifier is `mid-conversation-tool-changes-2026-07-01`.